**SentinelOne mentions both Prompt Security and Singularity AI SIEM for Claude. Which one does what?**

They handle two separate jobs within SentinelOne's integration with the Claude Compliance API. Prompt Security scans every prompt and response against your policies and flags violations in real time. Singularity AI SIEM (security information and event management) correlates Claude activity across your security telemetry to speed up investigation, detection, and response.

Check which Claude product you have, because the Compliance API returns different data for each. Claude Enterprise provides conversation content along with activity feed events. Claude Platform provides activity feed events only, and prompts and model responses are not available through the Compliance API there.